Better agentic search performance at a lower token count was the improvement that Anthropic highlighted for the model it launched on February 17, 2026. The same model arrived with extended thinking support and a context window of 1M tokens, which carried beta status at that time. It was built to balance speed with intelligence for everyday work. That model is Claude Sonnet 4.6.